Moving a demo deploy client into a real application takes more than swapping the stand-in tool for real code. Failure handling has to be added, for instance for a stream that ends early. The developer should also check whether the application matches what the demo takes for granted: a single `deploy` call, no budget, and no other call waiting on the client. These limits apply to the basic async tools loop in Claude Managed Agents (beta), which stops at the first idle stop reason other than `requires_action`.